`kms:PutKeyPolicy` and `kms:CreateKey` are required in the AWS account that hosts your organization before you set up a customer-managed encryption key (CMEK) on Claude Platform on AWS. The first sets a key's policy, and the second creates the AWS KMS key. These AWS permissions aren't the only prerequisites: CMEK also has to be turned on for the organization, and the person doing the setup needs the **Admin** role in the Claude Console.